**Shared API keys on Team and Enterprise plans**

A custom connector configured with an API key or other fixed credential gives all of its users the same credential on Claude Team and Enterprise plans. Custom connectors link Claude to remote MCP servers, which expose tools and data from external services. Because every member who uses the connector reaches the service with that one credential, it should be limited to what members are meant to access.